# Decision Guide: Redirect URI, Webhook Secret and Tokens for Zoom REST API Work

Several environment variables in a Zoom REST API integration depend on how the integration is built. The answers below follow the REST API environment variables reference in the Zoom plugin for Claude, found at `partner-built/zoom-plugin` in Anthropic's knowledge-work-plugins repository.

**Is the integration user-level?**
If so, the reference says it requires two things: the authorization code flow and `ZOOM_REDIRECT_URI`. That key is required in User OAuth mode and stores the authorization callback URL. Its location is Zoom Marketplace -> OAuth redirect/allow list.

**Will the integration receive events from Zoom?**
When it does, set `ZOOM_WEBHOOK_SECRET`. The reference marks it as required "If receiving events" and gives its use as signature validation for webhook events. Look for it in Zoom Marketplace by opening Event Subscriptions and reading the Secret Token. An integration that receives no events is not required to set it.

**Can both conditions apply to one integration?**
They are separate conditions in the reference: one concerns the OAuth mode, and the other concerns event delivery. A user-level integration that also receives webhook events meets both and needs `ZOOM_REDIRECT_URI` together with `ZOOM_WEBHOOK_SECRET`, alongside the always-required `ZOOM_CLIENT_ID` and `ZOOM_CLIENT_SECRET`.

**Where do the access and refresh tokens fit?**
`ZOOM_ACCESS_TOKEN` and `ZOOM_REFRESH_TOKEN` are not among the standard `.env` keys. The reference places them in a list of their own and labels them runtime-only values.